**`Couldn't resume the session.` in Claude Code**

`Couldn't resume the session.` is the error Claude Code prints when it can't read or process the saved transcript of the session you chose in the `claude --resume` picker. Claude Code ends the process, exiting with code 1, so that it doesn't continue in a partially loaded state. The message carries the retry command:

```text
Couldn't resume the session.
Run claude --resume <session-id> to try again, or claude to start a new session.
```

Before v2.1.216, this message didn't appear; a failed resume from the picker sat on the `Resuming conversation…` spinner indefinitely.